**Q: If I start two Managed Agents sessions with the same agent, the second one remembers what I said in the first, doesn't it?**

Not without a memory store. According to the Code with Claude 2026 workshop "Agents that remember," Managed Agents sessions are isolated by design. Each session is a silo, so something you tell the agent in one session is gone in the next, even when both use the same agent and environment. The workshop names this state the "goldfish" baseline and sums it up as "nothing persists." Its first remedy is a memory store, a persistent filesystem-like store that the agent can read from and write to across sessions.